Priya maintains a dev container for a Rust project and rebuilds it several times a week. Signing in through the browser after each rebuild has become a chore, and she wants her first session in a fresh container to start without it.

Claude Code can skip the first-launch login prompt when an earlier sign-in already exists. A rebuilt dev container that keeps its credentials in a volume counts as one, so Priya stores her Claude Code credentials in a volume. Signing in from the shell before the first session also counts:

```bash
claude auth login
```

If the prompt shows up anyway, possible causes include an expired sign-in that can't be refreshed, an administrator's `forceLoginOrgUUID` restriction, a `forceLoginMethod` setting that requires another kind of login, or a Claude Code version before v2.1.290.